**Delete File (Claude API, beta Files API)**

Delete File is the operation in the Claude API's beta Files API that deletes a file. The call is a `DELETE` request to `/v1/files/{file_id}`, where `{file_id}` is the ID of the file to delete. No other operation among the five in the beta Files API uses the `DELETE` method.

```http
DELETE /v1/files/{file_id}
```